**How much detail to give about your process**

Picture a capable person who has never seen your way of doing the task: the right amount of explanation is whatever would let that person follow it. The standard applies when Claude asks "What makes output good for this type of work?" about process, or "Can you give examples of when you'd use this skill?" about concrete usage. These questions make up the second step of creating a Claude skill through conversation.